**Keeping tokens out of a plugin's files**

Configuration files, git commits and documentation are three places where an access token for a Claude Code plugin's Model Context Protocol (MCP) server should never be written. The token belongs in an environment variable, and the plugin's README lists which variables are required. Authentication itself can be left to the OAuth flow. The mcp-integration skill in the plugin-dev plugin states these rules under token management.